Before restarting a tunnel's connector, check whether its connector token has been rotated. If it has, the old token is no longer valid for new connections, and the connector needs the fresh value. That value is found in the response of Rotate Tunnel Token, the Claude API call `POST /v1/tunnels/{tunnel_id}/rotate_token`. Rotation alone leaves existing connections intact. The call belongs to the Tunnels API research preview (header `anthropic-beta: mcp-tunnels-2026-06-22`), which can change with no deprecation period.